The `model` value in a Claude Messages API request does two jobs once threshold compaction (beta) is on: it answers the user, and it writes the summary whenever input tokens reach the trigger. A different summarizer, such as a cheaper model, cannot be chosen. In this Python call, `claude-opus-5-6` produces any compaction summary:

```python
response = client.beta.messages.create(
    betas=["compact-2026-01-12"],
    model="claude-opus-5-6",
    max_tokens=16000,
    messages=messages,
    context_management={"edits": [{"type": "compact_20260112"}]},
)
```